Rate limits for `claude-fable-5-2` are not shared with `claude-opus-5-5`. Each of the two models has its own, and at every tier the token limits for Claude Fable 5.2 are the lower ones. A limit that an organization knows from Claude Opus 5.5 does not carry over to the new model, even with no change of tier. The migration step is to look up the Claude Fable 5.2 limits first and move production traffic only after that check.